`sandbox.network.strictAllowlist` and `sandbox.network.allowManagedDomainsOnly` both tighten the network allowlist of the Claude Code sandbox, which isolates Bash commands. With `strictAllowlist`, hosts outside the allowlist are denied instead of triggering a prompt, and the key can go only in user or managed settings. With `allowManagedDomainsOnly`, the network allowlist is locked to managed settings, meaning the settings your organization deploys. That second key is valid only in managed settings.